Picture three Google Cloud projects that all attach end-customer user profile IDs to requests on Claude Models on Google Cloud (Google managed). All three need a connection to the organization where those profiles are created, and your Anthropic account team then needs to hear which projects were connected. A business offering zero data retention (ZDR) should first learn how to keep ZDR off a project if that project serves ineligible end customers. This per-project setup step is called linking.